A QA tester at a small software firm collects crash reports from a Windows conferencing client. Across several machines the reports show the numbers 4, 5, 6 and 7, and she needs to tell the developers where to look for each.

The client uses the Zoom Video SDK for Windows, and those numbers are `ZoomVideoSDKErrors` codes. According to the Zoom plugin's troubleshooting guide in Anthropic's knowledge-work-plugins repository, 4 is Memory_Error: memory allocation failed, so check system resources. Code 5 is Load_Module_Error, a failure to load a DLL, so check that the DLLs are present. Code 6 is UnLoad_Module_Error, a failure to unload a DLL, and the guide lists no solution for it. Code 7 is Invalid_Parameter, a bad parameter, so check for NULL pointers and check the HWNDs, the window handles passed to the SDK.